**Do I always append the failed result when ending an async call?**

*I assumed `messages` is append-only, so on shutdown my Claude Messages API agent adds a `failed` result after whatever is there. Is that right for async tools?*

Not in every case. Look at the call's last `tool_result` in `messages` and check whether a response from Claude comes after it. If one does, add the `failed` result. If none does, replace that last result with the `failed` one, so the call doesn't get a second result in that spot.

Replacement has a catch. The last result may be a progress update, which is a late result with `status: "running"` that carries partial output such as `120 of 228 tests done so far`. Copy that output into the new result's `content`, because overwriting the update otherwise loses it.